Six months after a loyalty feature shipped, Grace, a developer at a coffee roaster, is asked why it leaves out wholesale customers. The original request is in someone's email, and the decision was made in a meeting nobody wrote up.

The requirements and design play in Claude Academy's AI-native SDLC playbook keeps both halves of that history together. The request is a file named intent.md. Once the product owner approves it, Claude produces spec.md, the requirements and design spec. After the product owner has reviewed the spec and resolved its flagged concerns, spec.md is committed alongside intent.md.

The file pair then records two things: what was asked for, in intent.md, and what was decided, in spec.md. On a team following this play, Grace would open the two files for that change and compare the request with the decision.